**Applying `claude_desktop_config.json` edits without restarting Claude Desktop**

Quitting and reopening Claude Desktop isn't necessary each time `claude_desktop_config.json` changes. A developer who is debugging an MCP App (an app displayed with a Model Context Protocol tool call) and adjusts that configuration file can keep Claude Desktop running and have the edit picked up from the menu bar. With Developer Mode enabled under **Help > Troubleshooting**, open the **Developer** menu and choose **Reload MCP Configuration**.